**Our verifier can only write rules against `sub`, not `agent_id`. How do we survive the self-hosted Claude Managed Agents upgrade?**

Make each rule accept two forms: the value it matches today and the new format. Once you upgrade from 0.17.0 or earlier, the `sub` claim in agent tokens ends like this:

```
/issuers/<tenant>/agent/<agent-id>
```

The `<tenant>` segment is normally `default`. That pattern is the ending of the claim, so write the rule to fit a value that ends with it.

Skipping this is risky, because a deny rule that knows only the old format silently stops applying. For any service able to match other claims, `agent_id` is the recommended choice, along with `iss` if the service trusts several issuers.